**Q: In VS Code I run Claude Code in an editor tab. If I open an old chat from Session history while Claude is busy and then close it, do I kill the running task?**

Not since Claude Code 2.1.354 (December 21, 2026). That release changed Session history in the VS Code extension's editor tab: when you pick a session while Claude is working, the picked session opens in a new tab. Closing that new tab no longer stops the work in progress. The change applies to Session history in an editor tab and to the case where Claude is working at the moment you pick the session.